A weekend project, a text-adventure game with Claude as narrator, has grown a helper function that digs through the message list to find the final block and tag it for reuse on every turn. The developer would like to delete that code.

Prompt caching on the Claude API offers a simpler route. Passing `cache_control` at the top level of `messages.create()` automatically places the breakpoint, the marker that ends the cached prefix, on the last cacheable block. In Python:

```python
client.messages.create(
    ...,
    cache_control={"type": "ephemeral"},
)
```

This is the simplest option when fine-grained placement isn't needed, and it suits a story that only grows at the end. Explicit per-block markers remain the tool for precise placement, for example when many requests share a fixed preamble but differ in the final question, where the breakpoint belongs at the end of the shared portion.